Low impact, rare, but still worth fixing describes one outcome in prompt cache troubleshooting on the Claude Messages API. An earlier `cache_control` breakpoint, a marker for a cacheable part of the prompt, hits as usual, and something further along differs from the previous request. Because of the hit, `usage.cache_read_input_tokens` stays high. Because of the difference, cache diagnostics, the feature that compares the request with the one in `previous_message_id`, fills `cache_miss_reason` with a `*_changed` type.